Ten minutes after submitting a large group of translation requests to Claude, Diego notices that he used the wrong glossary. His internal dashboard needs a button to call off such a job, and a second button to clear old jobs away.

These are two separate methods for message batches in the Anthropic TypeScript SDK, both under `client.messages.batches` and both taking the batch ID as first argument. `cancel` is a POST to /v1/messages/batches/{message_batch_id}/cancel, and it returns a `MessageBatch`. `delete` uses the DELETE verb on /v1/messages/batches/{message_batch_id}, and it returns a `DeletedMessageBatch`.

```ts
client.messages.batches.cancel(messageBatchID, { ...params }) // -> MessageBatch
client.messages.batches.delete(messageBatchID, { ...params }) // -> DeletedMessageBatch
```

Diego wires the first button to `cancel` and the second to `delete`, and gives each handler its own type because the return values differ.